Xero feeds the Cash & Finance section of the business-pulse skill, in Anthropic's Small Business plugin, through three tools. `get_cash_position` returns the cash or bank balance. `get_profit_and_loss` supplies month-to-date revenue and the profit and loss trend, current month versus prior. `get_aged_receivables` covers receivables, accounts receivable aging and overdue invoices, reported with customer, amount and days overdue. A fourth tool, `get_contacts_and_receivables`, is deprecated in the Xero server, and the skill says not to call it.